Global Premier, Preferred and Select are the three tier names that appear on listings of firms certified to help organizations roll out Claude. A further tag, "Reseller", can sit next to a tier, which is the case for Classmethod, a Preferred partner. This labelling scheme belongs to the Service partners page of the Claude marketplace at claude.com/marketplace/service-partners.